**I've set up a few helpdesk integrations before. My understanding is that Pylon's integration for Claude can both open new issues and pull an issue's messages. Is that correct, and what else does it offer for issues?**

That's correct. The Pylon integration in the Claude Marketplace has `create_issue` for opening an issue and `get_issue_messages` for retrieving an issue's messages. In total, five of its tools deal with support issues: `create_issue`, `get_issue`, `get_issue_messages`, `search_issues` and `update_issue`. Going by their names, the remaining three fetch an issue, search issues, and update an issue. Those five make up half of the ten tools listed for the integration with Pylon's customer support platform.